Microsoft Foundry (hosted on Azure) supports mid-conversation system messages, which are `role: "system"` entries within the Messages API `messages` array, on six models: Claude Opus 5.5, Claude Opus 5, Claude Opus 4.8, Claude Sonnet 5.6, Claude Sonnet 5.5 and Claude Haiku 5.5. Microsoft Foundry (hosted on Anthropic) has a longer list, adding Claude Opus 5.6 along with Claude Fable and Claude Mythos versions 5.2, 5.1 and 5.